**How to pick the functions for a session history browser (Claude Agent SDK for Python)**

A tool that lets people browse past agent sessions can be assembled from session helpers in the Claude Agent SDK for Python. Each step names the release that added the helper, which sets the minimum version to install.

1. **List and open sessions.** Use the top-level functions `list_sessions()` and `get_session_messages()`, which version 0.1.46 added for retrieving past session data. Offset-based pagination for session listing followed in 0.1.51.
2. **Show metadata.** Call `get_session_info()`, added in 0.1.50. That release also gave `SDKSessionInfo` its `tag` and `created_at` fields.
3. **Let people label sessions.** Version 0.1.49 introduced `rename_session()` and `tag_session()`, the latter with Unicode sanitization.
4. **Offer fork and delete actions.** Both `fork_session()` and `delete_session()` arrived in 0.1.51.
5. **Display subagent work.** Since 0.1.60, `list_subagents()` and `get_subagent_messages()` have read the transcripts of subagents spawned during a session.
6. **Account for what delete removes.** Version 0.1.60 changed `delete_session()` so that it also removed the sibling subagent transcript directory along with the session file, matching the TypeScript SDK. A confirmation dialog should mention that subagent transcripts go too.

When the transcripts live in a `SessionStore` (the storage adapter protocol from 0.1.64), use the store-backed helpers. That release added nine of them, all async, among them `list_sessions_from_store`, `get_session_messages_from_store` and `fork_session_via_store`. If the adapter is a third-party one, its author can check it with the 13-contract harness `claude_agent_sdk.testing.run_session_store_conformance`.